**I assumed a tunnel client drops every open MCP call the instant it's told to stop. True?**

Not in the Helm chart for the Claude Enterprise MCP tunnel stack. A stopping tunnel client gives the calls that are still open some time to end, and the chart value `gateway.drainSeconds` decides how much. Left unset, the window is 60 seconds. The highest value it allows is 300 seconds.

To give open calls two minutes, for example, add the value under your existing `gateway` key in `values.yaml`:

```yaml
gateway:
  drainSeconds: 120
```

On an install that is already running, apply the change to put the new window in use.